**After patching the CRDs to `v1beta1`, I see PVCs in `cma` whose owner still reads `agents.x-k8s.io/v1alpha1`. Is that cosmetic? (Self-hosted Claude Managed Agents, GKE.)**

It isn't. Updating those owner references is the final step of the Agent Sandbox move, and it keeps deleted sandboxes from leaving volumes and Secrets behind. Run this for each environment's namespace:

```bash
for object in $(kubectl -n cma get pvc,secrets,pods,services -o jsonpath='{range .items[?(@.metadata.ownerReferences[0].apiVersion=="agents.x-k8s.io/v1alpha1")]}{.kind}/{.metadata.name} {end}'); do
  kubectl -n cma patch "$object" --type=json -p '[{"op":"replace","path":"/metadata/ownerReferences/0/apiVersion","value":"agents.x-k8s.io/v1beta1"}]'
done
```

If an admission policy refuses the Secret edits, drop `secrets,` from the loop. Then, whenever a sandbox from before the move is deleted, delete the Secrets whose names start with `<sandbox-name>-nonce`, or its session can't get a new sandbox.